# Five misconceptions about Claude Tag domain entries

Domain entries are the allow and block rules in a Claude Tag Bundle, managed through the Claude Tag API (beta, Claude Enterprise organizations only). The corrections below assume an environment that Anthropic hosts.

**"A path pattern can test query parameters."** It can't. Each item in `match.path_patterns` is an RE2 regular expression, and what it sees is the decoded path with no query string.

**"`/docs` means paths that begin with `/docs`."** A pattern may match at any position, so `/docs` also catches `/private/docs/plan`, along with `/docs` and `/docs-old`. A leading `^` ties it to the beginning: `^/docs/` covers what lies under `/docs/`, though not the bare `/docs`.

**"An allow entry only ever adds access."** With default settings it restricts its hosts to `GET`, `HEAD` and `OPTIONS`. A `POST` that previously passed on the environment's permission alone is then refused, unless a second allow entry or a credential matches.

**"A block entry stops all traffic to the host."** Entries see only requests routed through Agent Proxy. Pages opened with Claude's fetch tool, plain HTTP requests and some package installs fall under the environment's network access setting. Closing the host to the fetch tool and plain HTTP also takes an environment that doesn't allow it.

**"Entries can switch off GitHub or web search."** API requests and Git operations on GitHub depend on which repositories Claude can use, and domain entries neither allow nor block them. Web search runs on Anthropic's servers, so no network setting governs it.